Daniela runs pricing for a regional electronics chain. On Monday the assistant drafts a markdown, on Tuesday head office tightens the discount limit, and on Wednesday she finally reviews the draft. She wonders which limit counts and whether the assistant could have pushed the change live alone.

In the merchant agent design from Anthropic's September 2, 2026 commerce agents guide, every write tool produces a staged change with a server-generated ID. `apply_change` succeeds only for IDs approved through a real surface: a button in the operator's portal, a confirmation in the CLI, or the platform's own tool-approval prompt when the agent runs on Managed Agents.

Guardrails are re-checked at apply time against current limits, so Tuesday's tighter limit governs. Approval routes through the maker-checker flow the business already uses for that kind of change, and the model's most dangerous action is to propose.